`ResultType` values, which tell a client what kind of result a message holds, are extensible under Model Context Protocol (MCP) proposal SEP-2322, Multi Round-Trip Requests (created 2026-02-03). Extensions MAY add values beyond `"complete"` and `"input_required"`. The supported set MUST be built from the values in the core protocol plus any additional values of supported extensions that are advertised via capabilities. A client SHOULD treat a `resultType` value that it does not recognize as an invalid protocol response.